After hitting the ceiling on a 200K-token model, a patent analyst's developer moves her document-review agent to a bigger window and expects the clutter of old search results to stop mattering.

Sonnet 4.6 and Opus 4.6 provide a 1M-token context window, and the headroom is useful. More verbatim detail can stay in context, and lossy operations such as compaction, which replaces earlier turns with a summary, can be spaced further apart.

The clutter still builds at the same rate. The working set, meaning everything currently in the window, fills with stale tool results just as fast on a 1M model as on a 200K one; only the position of the hard limit differs. For re-fetchable search results, the Claude API's tool-result clearing (`clear_tool_uses_20250919`, enabled through betas in the Claude Cookbook's March 20, 2026 demo) remains worth trying, since it drops old output the agent can fetch again.